A podcast platform writes episode notes in the background, and nobody waits on the result. Its Claude Opus 5.5 requests still ask for quicker output, and the developer wants ordinary speed after moving to Claude Opus 5.6.

Those requests use fast mode through `speed: "fast"`. Standard speed comes from leaving the setting out. On the Messages API, remove `speed` (`Speed` in the C# and Go SDKs), and remove the `fast-mode-2026-02-01` beta header if it is sent. The request body then looks like this:

```json
{
  "model": "claude-opus-5-6",
  "max_tokens": 4096,
  "messages": [{ "role": "user", "content": "..." }]
}
```

If the notes were produced by an agent on Claude Managed Agents, the setting would live elsewhere. There, remove `speed` from the agent's `model` object, which the C# and Go SDKs call `Model`.